**Approved a later call but nothing comes back on the stream?**

Suppose one turn of a Claude Managed Agents session contains two custom tool calls. The first is allowed and unanswered. The second had `evaluated_permission` `ask`, and your client approved it with `user.tool_confirmation`. If the client now stops everything until the server echoes that `allow`, it may be waiting on itself, because the echo can depend on the first call being answered. Run the first tool and send its `user.custom_tool_result` without waiting, then run the second tool when the echo arrives.